Two routes back into Claude stay open on a missing phone or laptop if a Claude Enterprise administrator only ends the member's Claude sessions: the identity provider session on the device and the person's mailbox. Through either one, the holder of the device can sign in to Claude again. The order of the response matters for that reason. Before signing the member out of Claude, sign them out of the identity provider or disable their account in it.